# Code Review: A Setup Script for Agent Memory

This Python script prepares a memory store for Claude Managed Agents. Memory stores are a public beta feature that keeps small text files across sessions. The script runs on every deployment against an existing `store`, `agent` and `environment`.

```python
client.beta.memory_stores.memories.create(
    store.id,
    path="/formatting_standards.md",
    content="All reports use GAAP formatting. Dates are ISO-8601...",
)

session = client.beta.sessions.create(
    agent=agent.id,
    environment_id=environment.id,
)
# TODO: attach the store later with sessions.resources.add()
```

**Seeding call: correct shape, fails on rerun.** Pre-loading reference text ahead of any session is a supported, optional step, and `store.id` is rightly the first positional argument. The second deployment will find `/formatting_standards.md` occupied, and `memories.create` will answer `409` with `memory_path_conflict_error`. That error includes `conflicting_memory_id`, which identifies the existing memory. To change that memory, use `memories.update`, which addresses a memory by its `mem_...` ID.

**The TODO cannot work.** `sessions.resources.add()` does not accept `memory_store`. Stores attach only when the session is created, so the entry belongs in `resources`, where `file` and `github_repository` resources also go:

```python
session = client.beta.sessions.create(
    agent=agent.id,
    environment_id=environment.id,
    resources=[
        {
            "type": "memory_store",
            "memory_store_id": store.id,
            "access": "read_only",
        }
    ],
)
```

**Set `access` deliberately.** The entry needs only `type` and a `memstore_...` value in `memory_store_id`. Leaving `access` out means `"read_write"`, under which the agent may create, edit and delete files in the store. If this store holds only standards that the agent should follow, `"read_only"` as shown is the fitting value.